A finance controller reviewing price changes at a bookstore wants every profit figure in the assistant's replies to be traceable to a system record. Arithmetic done in the middle of a chat is something he cannot audit.

In Anthropic's anthropics/commerce-agents repository, the merchant agent's pricing-promotions skill tells Claude to quote margins rather than compute them, and it names where each one comes from. `margin_pct` comes from pricing context, the data returned by `get_pricing_context`. Three other fields, `margin_before_pct`, `margin_after_pct` and `margin_impact`, come from the staged change record, the change held for a person's approval. The skill draws one consequence from this: a staging note carries no margin claim. The controller finds the before, after and impact figures on the staged record, and the note attached when staging stays silent on margin.